Suppose a Claude request executed server tools, wrote part of an answer, and was then refused. Starting over on another model can rerun and rebill those tools, and the refusal's credit token may not work for a fresh start either. In the fallback credit beta on the Messages API (`fallback-credit-2026-07-01`), which discounts such retries, the token in this situation is accepted only if the second model picks up the partial answer, sent as a final assistant message. The flag that signals this is `fallback_has_prefill_claim` set to `true` in `stop_details`.